An agent that makes many tool calls may need more room than the context window gives it. Under Claude's beta tool runner, the API can condense the conversation into a summary at a token count you can set, and the runner returns the summary on its following requests with no extra code. Remember to include `compact-2026-01-12` among the betas when creating the runner, because it is not added automatically. The behavior, compaction at a token threshold, is enabled by a `compact_20260112` entry in the `edits` array of `context_management`.